### `--fork-session` and Claude Code cloud sessions

The Claude Code flag `--fork-session` does not work on cloud sessions, which are Claude Code sessions running on cloud infrastructure. Using it together with `--cloud <session-id>` fails with `--fork-session can't fork a cloud session, so nothing was opened or sent.` To get your message to the existing cloud session, drop the flag and run:

```bash
claude -p "your message" --cloud <session-id>
```